Lattice, the prediction capability in Strand AI's connector for Claude, works from routine H&E histology slides and predicts protein-marker channels from them. Strand AI's listing in the Claude marketplace says that this lets research teams recover spatial proteomics from archival tissue, and that doing so requires no extra staining and no sample consumption.